**Claude Approvals with GitHub auto-merge or a merge queue**

Claude Approvals adds a check to GitHub pull requests that reports who has to approve them, following a policy file in your repository. When that policy doesn't require a person's approval, GitHub auto-merge or a merge queue can land a change with nobody acting. The fix has two parts: make the **Claude Approvals** check required in GitHub, and add this rule to a root policy file that you enforce.

```yaml
# .claude/approvals.yml
version: 1
rules:
  - purpose: "A change takes one person who isn't an author."
    paths: ["**"]
    nested: inherit
    verdict:
      claude: comments
      seats: [{ count: 1, from: [humans, "!pr/authors"] }]
    advisory: [claude/code_review]
```

A repository rule can replace organization policy rules, even stricter ones, so first set `nested: inherit` on any organization rule you want kept.